# Worked Example: Connecting a Product Manager's Tools to Claude

Dana manages a product team that uses Slack for messages, Notion for notes and Linear for tracking work. She uses Claude in a browser at her desk and on her phone between meetings, and she wants all three tools within reach in both places.

**Step 1: Classify the tools.** Dana signs into Slack, Notion and Linear, and each is a cloud service. For tools of that kind, Claude uses a remote connector, which is a connection made through the web. GitHub or her company's SaaS product would be classified the same way.

**Step 2: Check the default.** Remote is where most Claude connectors sit, and it is the default choice because it works everywhere Claude is used. The alternative is a desktop extension, which goes through the Claude Desktop app and serves tools running on the person's own computer. None of Dana's three tools runs on her machine. An extension would also miss her main need, since extensions are unavailable on web and mobile.

**Step 3: Add the connectors.** Dana goes to the connectors page or the Connectors Directory, which are the places to browse and add remote connectors.

**Result.** With the tools connected, Dana can use them in the browser and on her phone without repeating any setup. They are also available if she opens Cowork, Claude Desktop or Claude Code.